# Design note: which Claude organization a Claude Tag message refers to

Two links connect Slack to Claude organizations in Claude Tag. A Slack workspace is paired to an organization, and a user's own Claude account is connected to an organization. These can differ, so the place where an error appears determines which organization to investigate.

**The turned-off reply.** "Claude Tag has been turned off for your Claude organization" can come from a channel mention, a DM, or `@Claude connect`. Its parenthetical identifies the organization whose **Enable Claude Tag in Slack** switch counts. Ordinarily that is the one the workspace is connected to. In a DM, it is the organization that the user's connected claude.ai account belongs to, since that organization's setting failed the check.

**The restricted-compliance message in a channel.** Here the subject is the organization the workspace is paired to. If the pairing points at the wrong organization, a trial one for instance, an Owner in that organization can revoke it so the workspace can be paired to the right one. Revocation deletes the workspace's Claude data irreversibly.

**The same block in personal surfaces.** A DM with Claude, the Claude app's **Home** tab, and Slack's assistant panel display "Claude in Slack is not available for your organization". Only the user sees it in a DM or the assistant panel, and it isn't kept in the conversation; the **Home** tab keeps showing it. In a DM or on the Home tab, the message concerns the organization the user's own account is connected to. Someone who also belongs to an organization without a restricted compliance configuration can click **Disconnect** on Claude's Home tab, then reconnect with that organization active.